**What Claude API tracing records: four kinds of work**

API tracing on Claude Platform exports spans to an OpenTelemetry destination. A span is a record of one operation. In mid-December 2026, tracing grew to cover four more kinds of work.

*Advisor calls.* When the advisor tool calls its model, each call gets an `anthropic.model_request` span. That span carries the advisor's model and token usage.

*Compactions.* Compactions in Claude Managed Agents sessions are traced too. The model and token usage of a compaction sit on the spans for its model requests. A query that used to read those values from the `anthropic.compaction` span has to be updated.

*OpenAI-compatible requests.* A request to `POST /v1/chat/completions`, the OpenAI-compatible endpoint, produces an `anthropic.chat.completions.create` span. If the telemetry destination is set to Full content, it receives the prompts and responses of these requests as well.

*MCP traffic.* The API sends requests and notifications to your MCP servers, for example `initialize`, `tools/list`, and `tools/call`. Each has an MCP client span, both on the Messages API and in Managed Agents sessions. The `traceparent` value that arrives at your server references that span.

| Work being traced | Span | Announced |
|---|---|---|
| Advisor tool calling its model | `anthropic.model_request` | December 16, 2026 |
| Managed Agents compaction | usage on the spans for its model requests | December 16, 2026 |
| `POST /v1/chat/completions` | `anthropic.chat.completions.create` | December 15, 2026 |
| Messages to MCP servers | MCP client span | December 15, 2026 |